**Save** on the IP allowlist settings page triggers a single safeguard: the page compares your current address with the list to make sure you aren't about to lock yourself out. The check goes no further than that address. It does not cover your servers, your teammates, or an address you might connect from tomorrow. The same behavior applies in the Claude Console for Claude Platform and in claude.ai for Claude Enterprise, where IP allowlisting is in beta.